The testdino-manual-tests skill in the TestDino plugin names four kinds of request as a good fit for it. They are creating a manual test case, updating preconditions or steps, listing the manual cases in a suite, and creating a new manual test suite. Each one deals with TestDino's manual QA cases or suites rather than with manual execution runs, which use separate manual-run tools.